`chat_cowork_unified` is a value of the `product` field in `GET /v1/organizations/analytics/usage_report`, the legacy Claude API usage report for Claude Enterprise organizations (key scope `read:analytics`). It stands for Chat and Cowork unified, which is Cowork's features inside claude.ai chat. When a member has it turned on, that member's chat and Cowork usage is reported under this value instead of `chat` or `cowork`. As a filter, the value is accepted only where Chat and Cowork unified is available.